**Thirty-eight animated backdrops for the Claude desktop app**

Thirty-eight animated backdrops, shown behind the chat with frosted-glass panels, are available for the Claude desktop app through one plugin in the Claude marketplace. Someone who wants a plugin to learn from can read this one, copy it and change it, because it is published as an example for that purpose. The plugin that carries these backdrops is called Theme Examples.